**Check your organization before attaching an EFS bucket**

Make sure you're acting in the right Anthropic organization before you put a bucket to use for Enterprise Frontier Safeguards (EFS) customer-owned storage, a beta feature that stores Sealed Safety Data in your cloud account. In the Claude Console, check which organization you're signed in to. For the Admin API, check which one owns your key or token. The reason is that choosing the bucket for a workspace, or the first successful attach request, ties the bucket with its name, IAM roles, and KMS key to that organization, and you should regard this tie as permanent.